A developer's log analysis tool asks a second Claude agent, "Does this finding look right?" The developer wants that checker to examine the evidence itself rather than approve a plausible write-up.

The orchestration-mode example for the Claude API (Python SDK, `claude-opus-5-6`) uses an adversarial verifier prompt. Each verifier is a subagent holding a bash tool and `report_findings`, an application-defined tool for returning results. Its instruction reads:

```python
"Adversarially verify the subagent result below: try to REFUTE it. Re-derive the "
"claims yourself with bash rather than trusting the result, and look for evidence "
"that contradicts them. Default to refuted if uncertain. Call report_findings with "
"summary 'refuted: <why>' or 'confirmed: <why>', citing the file:line or command "
"output that decided it.\n\n"
```

The subtask and the result under review follow this text. Uncertainty counts as refutation, and either verdict must cite the deciding file:line or command output. The example's bash tool runs commands without a sandbox.